A product owner's review comes before any commit of agent-written intent, and corrections are made at that point. The rule holds whether an event trigger or an agent produced the intent. Work can begin from a filed ticket, from an incident raised through an alert, or from one person's idea, and each of these starting points leads to the same document: the `intent.md` proto-spec that opens the development process in Anthropic's AI-native SDLC playbook for the software development lifecycle.